Section 6.1.1 of the FDA Clinical Protocol Template, part of the clinical-trial-protocol skill in the anthropics/healthcare repository, asks a protocol to indicate whether the study intervention (the drug, biologic or device being tested) is commercially available and being used in accordance with approved labeling. When the intervention is a device, the writer also notes whether any modifications have been performed for the study.